**Hi, first plugin here! My Claude Code plugin talks to an MCP server that needs a bearer token. Can I just paste the token into the JSON config, or where is it supposed to go?**

Don't paste it in. On token management, the server types reference in the plugin-dev toolkit's mcp-integration skill says "Never hardcode tokens" and tells you to use environment variables instead. The config then holds a placeholder for the variable and no literal secret. In this example from the reference, the `Authorization` header takes its token from the `API_TOKEN` environment variable:

```json
{
  "api": {
    "type": "http",
    "url": "${API_URL}",
    "headers": {
      "Authorization": "Bearer ${API_TOKEN}"
    }
  }
}
```